**Coming from plain message calls, I expected a Claude Managed Agents session to spin up its agent on the fly. It doesn't?**

It doesn't. A session needs an agent that already exists, so `client.beta.agents.create()` comes first and `client.beta.sessions.create` points at its result. In TypeScript the reference can be the bare ID or an object that also carries the version:

```typescript
// short form
await client.beta.sessions.create({
  agent: agent.id,
  environment_id: environment.id,
});

// object form
await client.beta.sessions.create({
  agent: { type: "agent", id: agent.id, version: agent.version },
  environment_id: environment.id,
});
```

Here `agent` is the value returned by `agents.create`, and `environment` is the value returned by `client.beta.environments.create`. The agent holds `model`, `system` and `tools`. It is persistent, so the creation step happens once and many sessions can refer to the same ID.